A session that had accumulated hundreds of images could fail on every turn in older releases of Claude Code, each time with the API's `Request rejected as unprocessable by the model` error. Newer releases can respond to that refusal by dropping older images and documents from the request and resending it. This behavior is available in Claude Code v2.1.290 or later. When the error still repeats in a conversation with images or documents, removing them by hand with a double Esc or `/clear` remains the fix.